Which commit did a plugin marketplace's synchronization last read? The Claude Enterprise Plugins API records the commit seen by the latest attempt to reach the repository, regardless of whether its content was then accepted. Attempts whose `sync_status` outcome is `failed_auth` or `failed_transient` don't alter the record. Before any attempt has read the repository, and for a marketplace with no repository synchronization, the record is null. List Plugin Marketplaces returns it as `last_sync_read_sha`.